A professor who runs a housing clinic at a law school has set aside time for plugin setup and wants to know which papers to pull from the shared drive first.

Part 4 of the `cold-start-interview` skill answers that. The skill is the one-time clinic setup for the legal-clinic plugin in Anthropic's claude-for-legal repository. This part covers seed documents, is budgeted at 3-4 minutes, and has Claude ask the supervising professor for three things, as many as the professor has:

1. The clinic handbook or procedures doc, which feeds `/ramp`, the student onboarding command.
2. Filing guides and local court rules, which feed `/draft` formatting.
3. The intake form, which becomes the backbone of `/client-intake`, plus a scrubbed example case file if one exists.

She gathers what she has and starts the interview:

```
/legal-clinic:cold-start-interview
```